**Q: I build APIs for a living, so I'm curious about a concrete case. What changed on Money Forward's API work after it brought in Claude Code, and what was left for the developers to do?**

On Money Forward's Public API Initiative, the time to implement an API endpoint dropped from 2 days to 5 hours. Anthropic's case study on the Japanese financial software company describes this as a 70% reduction. Claude Code generated approximately 80% of the implementation code. The developers' role shifted from writing code to directing it. According to the case study, they planned the architecture, reviewed the output and made the judgment calls that matter.